An event-ticketing company has an agent that updates seating maps for forty venues. Since the developer dropped Claude Fable 5.2 to `medium` effort to save time, some runs end after a dozen venues with a list of what remains and an offer to continue.

Effort sets how much the model thinks, and Claude Fable 5.2 is more likely to stop early at lower levels. Agentic work at `low` or `medium` should therefore carry system prompt text about finishing. Anthropic's suggested text begins:

```text
# Finishing work
Please avoid stopping while you still owe work the user asked for. Be persistent and do not stop unless needed.
```

The rest tells Claude to work through ordinary obstacles such as timeouts, leave deliberate blockers alone and report them, and still confirm risky or destructive actions. The text goes into new conversations only, since changing `system` on a resumed one can cause a 400 error.